# Triage guide for a help desk supporting Claude Code

When a developer reports a Claude Code error, the wording often shows where to look: the sign-in, the installation or the data retention setting. These messages apply across the CLI, the Desktop app and cloud sessions.

| The developer sees | Look at | What it means |
| :- | :- | :- |
| `Cloud sessions aren't available with this Console sign-in. They need a claude.ai sign-in.` | Sign-in | A Console sign-in cannot be used for cloud sessions. |
| `Cloud sessions need a claude.ai sign-in` | Sign-in | Cloud sessions require claude.ai credentials. |
| `Release verification failed for Claude Code <version> (<reason>). The update was not installed.` | Installation | The release did not pass verification and was left uninstalled. |
| `Auto-update failed · Run claude doctor` | Installation | The automatic update failed. |
| `The Cyber Verification Program is not available with the data retention setting of this session` | Data retention | The session's retention setting excludes the program. |

**For a sign-in message,** ask how the developer signed in. Someone on a Console sign-in needs to use claude.ai before cloud sessions become possible.

**For an installation message,** separate the two cases. A verification failure states its reason in parentheses, so collect the full line, and treat the named version as not installed. For the auto-update message, have the developer run `claude doctor`, as the text directs.

**For the data retention message,** explain that the Cyber Verification Program is not offered under every data retention setting. The program is covered in the support article at https://support.claude.com/en/articles/14604842-real-time-cyber-safeguards-on-claude.